A textbook publisher's chapter-drafting pipeline has a cleanup step that trims the unfinished last paragraph whenever Claude declines partway through a microbiology chapter. Since the team switched on Resumable Messages, the cut-off paragraph is no longer in the response at all, and the retry code finds no fallback credit token.

Both changes follow from how Resumable Messages treats a Claude API refusal, the response returned when a safety classifier declines a request. With the feature turned on, the block that was interrupted is left out of `content`. The refusal can also return a token for resuming on another model, and that token replaces the fallback credit token, which a hand-written retry otherwise redeems to avoid paying for a second cache write.

The pipeline's retry should look for the resume token instead. A refusal can return one but isn't guaranteed to, so the code also needs a path for its absence.